Mariana administers Claude for an architecture firm and wants to know who can open the project used for a museum bid. So far she has been messaging team leads and pasting their answers into a spreadsheet that goes stale within days.

The Claude Compliance API answers her question directly. Its List project collaborators endpoint returns the users, groups and organization-wide grants on a given Claude project:

```
GET /v1/compliance/apps/projects/{project_id}/collaborators
```

Each entry in the response represents one active role assignment on the project. Mariana should therefore read the output as a list of grants. A single row may stand for one person, for an RBAC (role-based access control) group, for the whole organization, or for everyone holding a certain organization-level role. She substitutes the museum project's ID for `{project_id}` and sends a GET request to `https://api.anthropic.com`.